An assessment produced by the aia-generation skill, in the ai-governance-legal plugin of Anthropic's claude-for-legal repository, does not constitute any regulatory conformity assessment. The skill says that where a regime such as the EU AI Act requires a formal conformity assessment, that is a separate exercise. Such an exercise needs external legal review and technical documentation that go beyond what the skill generates.